A logistics company's platform lead wants to run Claude agents on a server that her own team operates, so that freight-tracking automations sit next to the rest of the company's systems. She has heard of self-hosted Claude Managed Agents and is looking for the way to get started.

Access to self-hosted Claude Managed Agents is requested by contacting the company's Anthropic account team. Her first step is therefore a message to the people at Anthropic who handle her company's account.

One case needs no new request. If she already belongs to a Claude Console organization that has access, she signs in to the Claude Console at https://platform.claude.com and switches to that organization. A colleague in another department may have arranged access earlier, so checking her list of organizations first can save her a request.